**Subagents in Claude Code**

Subagents in Claude Code are suited to parallel work, with the main session aggregating the results they produce. Typical uses include searching different parts of the codebase, reviewing a diff along separate dimensions, and generating competing implementations at the same time.